Ingrid administers endpoints at an engineering consultancy, and her team enters every application setting directly in their management console. She does not want to build Claude Desktop's configuration in the app. She only needs her console to know which settings exist.

A Claude Desktop configuration template fits that way of working. The template lists the settings that a device management tool can set for the app, and it holds no values. Ingrid exports one and then fills in the values herself in the management console or a profile editor.

This differs from an exported profile, which carries a configuration already built in the app. To get a template, she turns on **Help → Troubleshooting → Enable Developer Mode** and chooses **Developer → Export Configuration Template…**.